**Resumable Messages: header, terms and overriding rules**

Resumable Messages is a Claude Platform beta that uses the header `resumption-2026-10-08`. It is provided under your agreement with Anthropic, such as the Commercial Terms of Service, and under the Beta Services section of the Service Specific Terms. Enabling it on a request changes which instructions apply at a stop. The resumption rules for SDK helpers, tools, message threads, Message Batches and other features take the place of those features' own steps for that same stop.